The Systems step opens the Claude for Manufacturing onboarding interview. Its instruction to Claude is to ask one open question for each of four categories: orders and invoicing, design or CAD, maintenance, and documents and email. One example wording is "What do you use for maintenance, if anything?" No product is to be named as an option, since a list of examples reads as the plugin's preference. Any name is accepted, and so is none.